**Why a new PHP SDK name is cased like `APIKey` or `GitLab`**

`APIKey` and `UserID` put their initialisms in capitals, while `GitLab` is a product name, not an initialism, that keeps its own capitals. New hand-written public PascalCase and camelCase names in the Anthropic SDK for PHP must follow both patterns, though an initialism at the start of a camelCase name is excused. Also exempt are names, parameters or options that override or implement existing ones, or that are the same option on another client. Reviewers raise wrong casing as "Important" under `REVIEW.md` in the anthropics/anthropic-sdk-php repository.